**`CLAUDE_CONFIG_DIR`: breaking change in Claude Code 2.1.347**

`CLAUDE_CONFIG_DIR` went through a breaking change in Claude Code 2.1.347: when it is set, the instructions in `~/.claude` stop loading. Two steps keep them. First, add this line to the `CLAUDE.md` in the directory that `CLAUDE_CONFIG_DIR` names:

```
@~/.claude/CLAUDE.md
```

Second, link that directory's `rules` to `~/.claude/rules`.